**Can a read tell me whether a repository was granted both ways?**

Not while write access remains. Someone in claude.ai may give a Claude Tag Bundle write and read-only access to `acme/web`, yet a read shows it under write access alone. Remove it from that list only, and it moves into the read-only list. A full revocation includes both lists and omits the repository from each:

```json
{"repositories": ["acme/api"], "read_only_repositories": ["acme/docs"]}
```

The read behaving this way is Get Bundle Repositories, and the body goes to Update Bundle Repositories. Both are in the Claude Tag API (beta, Claude Enterprise organizations only).